Mei runs operations for an online music school. One lesson was recorded by mistake, and she asks her developer how to find that recording and remove only the unwanted file while leaving the rest alone.

The Zoom Video SDK API handles cloud recordings at three levels, as listed in the Zoom plugin's Video SDK API reference:

```
GET    /videosdk/recordings
GET    /videosdk/sessions/{sessionId}/recordings
DELETE /videosdk/sessions/{sessionId}/recordings
DELETE /videosdk/sessions/{sessionId}/recordings/{recordingId}
```

The first call lists the recordings of the whole account. The second narrows the list to one session. The two DELETE calls differ in reach: without a `recordingId`, the request deletes the session's recordings (`recordingDelete`), and with one, it deletes a single recording file (`recordingDeleteOne`). Because Mei wants only one file gone, her developer should use the last path and supply both `sessionId` and `recordingId`.